**Setup-created certificates or your own? A choice for Claude Enterprise MCP tunnels**

The proxy in an MCP tunnel deployment for Claude Enterprise identifies itself to Anthropic with a server certificate, and a certificate authority (CA) signs that certificate. Either the setup component of the tunnel stack creates these certificates, or you supply your own. The choice changes which credentials you handle.

**When the setup component creates them**

- You need a setup token from an Owner. It authorizes the setup component to add, view, and revoke the tunnel's CAs, lasts 1 or 7 days, and is revoked by an Owner after setup.
- The CA is good for 5 years. Replacing it takes a new setup token, so plan on asking an Owner again at that point.
- The setup component registers its CA through Anthropic's tunnel certificate API, a beta API.

**When you bring your own**

- No setup token is required.
- The upkeep is different, so don't assume that the setup component's lifetimes and renewal steps describe your certificates.

**When your own code calls the certificate API**

Code that calls the tunnel certificate API with a setup token has one more obligation. It must include the required beta header:

```http
anthropic-beta: mcp-tunnels-2026-06-22
```

**What to watch on either path**

Requests through the tunnel fail once any of three credentials expires: the CA, the server certificate, or the connect token, which is the credential that lets a tunnel client connect and receive requests. The setup token isn't on that list, because a running install doesn't depend on it. Track the three expiry dates whichever way the certificates were made.